**Improving Microsoft 365 connector search results**

Searches through Claude's Microsoft 365 connector respond to how the prompt is written. When results are incomplete or irrelevant:

- Be specific about what you're looking for.
- Specify locations, such as site names, date ranges, or document types.
- Use exact phrases for better matching.
- Break complex questions into simpler, more focused ones.
- Double-check the spelling of names, projects, and technical terms.

"Search the Engineering team site in SharePoint for architecture documents" is an example of naming a location. Like any prompt that names SharePoint or Teams, it needs a work or school account.